**Python: what type should my MCP-to-custom-tool converter return?**

Return `BetaManagedAgentsCustomToolParams` from `anthropic.types.beta`, the custom tool declaration type for Claude Managed Agents (beta). The input is an `mcp.types.Tool` from the MCP SDK:

```python
from typing import Any, cast
from anthropic.types.beta import BetaManagedAgentsCustomToolParams
from mcp import types


def to_custom_tool(tool: types.Tool) -> BetaManagedAgentsCustomToolParams:
    return {
        "type": "custom",
        "name": tool.name,
        "description": tool.description or tool.name,
        "input_schema": cast(Any, tool.inputSchema),
    }
```

The tool's name fills in when the server supplies no description, and the cast passes the schema dictionary to the SDK's typed parameter unchanged. This function sets no `permission_policy`. Custom tools default to `always_allow`, so add a policy for each tool you convert.